**Briefing: the NetDocuments plugin for Claude**

NetDocuments is a plugin listed in the Claude marketplace, on the page claude.com/marketplace/plugins/netdocuments. The listing sums up its purpose in one line, "Securely access your documents in NetDocuments", and carries an "Add to Claude" link that opens in a new tab.

**What it reaches.** The plugin works with a user's NetDocuments repository, the place where that user's documents are held in NetDocuments. According to the listing, a person can search that repository and retrieve documents from it directly from Claude.

**What people do with it.** Three kinds of work are named in the listing. Users can ask questions, they can generate playbooks, and they can draft new documents based on their precedents.

**Access and governance.** The listing states that this work is done "with full respect for your organization's permissions and governance policies." That statement, like the word "securely" in the tagline, is the listing's own description of the plugin.

**Tools.** Under the heading Tools, the marketplace page names two entries for the NetDocuments plugin:

- `search`
- `fetch`

Those two are the whole tool list. Asking questions, generating playbooks and drafting from precedents appear in the listing as uses of the plugin, and none of them is the name of a separate tool.